**PHP here. My runner sets `outputConfig.taskBudget.remaining`, and everything works until `compactBeforeNextTurn()` produces a 400. Connected?**

Yes, that field is the cause. When the Claude SDK tool runner builds an on-demand compaction request (the summarization beta, `compact-2026-09-04`), it drops some parameters, but it forwards the task budget unchanged. A compaction request with the budget's `remaining` value set returns a 400 error.

Leave `remaining` unset on any runner that compacts on demand. The field's name depends on the SDK language:

- Java and PHP: `outputConfig.taskBudget.remaining`
- C# and Go: `OutputConfig.TaskBudget.Remaining`
- Other SDKs and the API: `output_config.task_budget.remaining`

It is the `remaining` field that has to stay empty, since the runner will not strip it for you.